**Where a skill's settings go**

Henrik, a technical writer, is creating his first Claude Code skill in Markdown. He put a title on line one and the settings beneath it, and he isn't sure the layout is right.

It isn't. Claude Code reads those settings from frontmatter, a block of YAML at the very top of the file between two `---` lines. The opening `---` must be the file's first line, so the title has to move below the block:

```markdown
---
description: Drafts release notes from recent changes
---
Group the changes by feature and write one sentence for each.
```

Everything after the closing `---` is treated as the instructions. Skills, subagents, output styles, and rules all take their configuration from frontmatter, but each file type accepts its own set of fields: `description` is an example for a skill, `tools` for a subagent.